`cold-start-interview`, the onboarding skill of the product-legal plugin in Anthropic's anthropics/claude-for-legal repository, branches its questions by practice setting. With a midsize or large-firm user, Claude is instructed to ask about the approval chain, billing thresholds, and who signs off above that user. With an in-house user, Claude is instructed to ask about the escalation matrix, who the GC/CLO (general counsel or chief legal officer) is, and when something goes to the business.